A data analyst asked Claude to tidy up a folder of exported spreadsheets. One cleanup command never ran, and no approval dialog appeared, so she opened a helpdesk ticket asking why she wasn't given the choice. She was working in the Claude tab in Manual mode, on Claude Desktop on 3P (the third-party-provider deployment) with Microsoft Foundry.

Starting with Claude Desktop 19.39161.1, such a session asks the inference provider to review Claude's shell commands. When that review flags a command, the command doesn't run, and Claude doesn't ask the user about it. The helpdesk can tell her that a flagged command being skipped without a prompt is expected. No Claude Desktop setting turns the review off, including setting `autoModeEnabled` to `false`.